**Back when Haiku 4.5 showed up in Claude Code, I picked it and noticed Sonnet doing my planning. Meanwhile my colleague on Bedrock didn't get upgraded at all. What was going on?**

Both things matched the Claude Code 2.0.17 release of October 15, 2025. That version put Haiku 4.5 in the model selector, and choosing it automatically used Sonnet in plan mode and Haiku for execution. The release called this arrangement SonnetPlan, and it was the default. Your colleague's case was the stated exception: the third-party providers, Bedrock and Vertex, were not upgraded automatically at that time. Users there could upgrade manually by setting the `ANTHROPIC_DEFAULT_HAIKU_MODEL` environment variable.